**Found an `environment_variable` credential whose value ends in `%2`. We run the egress gateway with self-hosted Claude Managed Agents and haven't upgraded yet. Rotate it right now?**

Wait until every egress gateway is upgraded. On deployments that use the egress gateway, sandbox code could read `environment_variable` credentials whose value contains `%25` or ends in `%2`. Replace such a credential while an older gateway is still in place and the replacement could be exposed as well.

Go through your credentials for both patterns and note the ones that match. After the last egress gateway is on the new release, replace them all. Don't skip that final step, because an exposed secret remains valid until you replace it.